Message threads on the Claude API, which let calls after the first send only new messages, fit a specific workload. It makes many calls over one growing history that is append-only, meaning nothing already sent gets edited. The gaps between calls, counting tool time and the user's pauses, are shorter than a thread lasts. There is also something heavy to leave out of each request: a long accumulated prompt, large payloads, or a slow uplink.